**Q: As a platform with Claude-based offerings for our customers, we signed terms with Anthropic a while back. Can we turn on Claude Opus 5.6 under Legacy ZDR with no further steps?**

One step remains at minimum: your account team must confirm that you're eligible to use Claude Opus 5.6 under Legacy ZDR (legacy zero data retention). Earlier paperwork doesn't replace that confirmation.

By default, a platform that offers Claude to its own customers must also accept the Platform Zero Data Retention terms. There are two ways around that. Either the terms you signed earlier cover Claude Opus 5.6, or your account team confirms that you have only non-promptable offerings, in which case those offerings don't need the terms. Having signed something before helps only if it covers this model.